No build step stands between the source of the Contract Reasoning server and running it. Its files are plain `.mjs` that run as they are, its database access goes through `node:sqlite`, and `.mcp.json` launches `src/index.mjs` directly. Node.js ≥ 22.13 on the PATH is a prerequisite. In the Claude for Healthcare plugin, which Anthropic labels experimental, this server source is found under `servers/documents/`.